**Q: I thought viewers could only see file names and details, not the files themselves. Is that true for Claude on Google Cloud?**

That belief is mistaken for Claude Models on Google Cloud (Anthropic managed): `roles/claude.viewer` can download files. A single IAM permission, `files.get`, authorizes both of these routes:

```
GET /v1/files/{file_id}
GET /v1/files/{file_id}/content
```

The first returns a file's metadata, and the second downloads its content. Because one permission covers both, holding it gives access to both.

Admin (`roles/claude.admin`), User (`roles/claude.user`) and Viewer (`roles/claude.viewer`) all hold `files.get`, so none of the three predefined roles is limited to metadata. When you grant the Viewer role, treat it as including access to file contents.